An administrator of a Claude Console organization may need to settle where Claude's inference takes place and where data is stored. Both locations are set by data residency. The same administrator may also want to know the length of time for which Anthropic holds data, including the zero data retention case, and that subject goes by the name data retention.